**Q: Everything under `/v1/organizations` is a CloudTrail Management event on Claude Platform on AWS, right? So why can't I find my nightly cost report's calls among them?**

The path prefix doesn't decide the event type. Workspace routes such as `GET /v1/organizations/workspaces` are indeed Management events, but the two Usage and Cost Analytics API routes are logged by CloudTrail as Data events, so look for your report's calls there.

| Request | IAM action | Event type |
| --- | --- | --- |
| `GET /v1/organizations/analytics/usage` | `ListAccountUsage` | Data |
| `GET /v1/organizations/analytics/cost` | `ListAccountCost` | Data |

Each route has a separate action in the `aws-external-anthropic` namespace. A report that reads only cost data needs `ListAccountCost`. If it later reads usage data as well, add `ListAccountUsage`.